**Questions and Answers: The Taplio Plugin for Claude**

*What does Claude do with Taplio's tools?*
Taplio says that Claude handles a range of LinkedIn tasks. It looks into which posts are performing in the user's niche, and it uses the person's profile and preferences to write drafts in a voice like theirs. Claude also adds the user's images or video, queues posts for that user's best times, and reports analytics in plain answers instead of a dashboard.

*Are there ready-made routines?*
Four guided workflows come built in:

| Workflow | What Taplio says it covers |
|---|---|
| Post now | An idea becomes a queued draft in one exchange |
| Performance debrief | What worked this month, and what to do next |
| Build a series | Inspiration from Taplio's 5M+ viral posts database |
| Plan your week | A full week of content, drafted and scheduled |

*Does the plugin scrape LinkedIn?*
Taplio says that it does not. The company states that the plugin is not a scraper driving a hidden browser, and that it runs on the user's own Taplio account, connected to that user's LinkedIn.

*Must anything be installed, or any login details handed over?*
Taplio's answer is a single line: "Nothing to install, nothing to host, no cookie or password shared."